The second school-mentor entry in the AI School by MakeBox plugin is described in its Claude marketplace listing as a "Patient AI-school mentor for AI School by MakeBox". It is meant for a learner who wants a guided session. The listed kinds of session are choosing a path, studying a lesson step by step, starting a project and preparing a question for the human teacher. It shares its name with an earlier entry that onboards learners.